**Q: What's Bryan McCann's prediction about AI and starting a business?**

McCann, You.com's CTO, expects AI to lower barriers to entry and let more people turn ideas into reality quickly. In Anthropic's customer story on You.com, he said: "I think the time to execution will drop for many things—using AI is like having access to designers, engineers, PMs, CFOs, etc. This will provide more equal access to knowledge and experience, allowing more people to go from an idea to a business or product much faster." This is his forecast about the future, not a result that You.com had measured.